An engineering consultancy already tags its documents with Microsoft Purview sensitivity labels, also called MIP labels. A developer building a usage dashboard wants to show how labeled files are used in Claude, and currently asks staff to log their uploads in a spreadsheet.

The Compliance API Activity Feed can supply this information. It shows the sensitivity labels of files that members upload to a chat or a project. The dashboard calls `GET /v1/compliance/activities` with a Compliance Access Key or Admin API key carrying the `read:compliance_activities` scope.

File names need a separate lookup, because file activities do not include them. The developer passes the activity's `claude_file_*` ID to the matching metadata endpoint with a Compliance Access Key that has `read:compliance_user_data`. That lookup stops working once the file is deleted.